Two engineers at a print-on-demand shop are dividing up work on an agent that prepares large catalog files, a job of several minutes. One assumes that once Claude has been told a job is underway, Anthropic's side will monitor it and deliver the output.

Async tools on the Claude Messages API leave all of that to the application. After answering the slow call with a `tool_result` whose `status` is `"running"`, the shop's code has four duties:

- Run the work, here the catalog job.
- Keep track of the running calls, since the API doesn't report them.
- Do the waiting, which means leaving a call to the wait tool (`wait`, declared in `tools`) unanswered until a result is ready.
- Send each result when it's ready, as another `tool_result` with the original call's `tool_use_id`.

The API reads a call's state only from the conversation.